**New to all this. Is there something that makes Claude check each pull request without anyone having to ask?**

Yes, it's called Code Review. This Claude Code integration provides automatic review on every pull request (PR), so nobody needs to request each review by hand. Its purpose is to catch bugs before a human reviewer looks at the change. Code Review is a separate integration from GitHub Actions and GitLab CI/CD, which run Claude in your CI pipeline for broader automation. GitHub Actions, for example, also handles issue triage and scheduled maintenance. When the thing you need is a review on each PR, Code Review is the integration made for it.